Switching a C# request from the API's recommended refusal fallback to a fallback model of your own choosing changes one property and leaves the beta alone. In the Anthropic C# SDK's beta messages call, `Fallbacks = new Default()` becomes the array form:

```csharp
Fallbacks = new([new("claude-opus-4-8")]),
Betas = ["server-side-fallback-2026-07-01"],
```

This example does not suit `claude-sonnet-5-6` or `claude-sonnet-5-5`, which may name only certain Sonnet models. Both variants are server-side, both are documented solely for the Claude API and Claude Models on Google Cloud (Anthropic managed), and both depend on the same beta, `server-side-fallback-2026-07-01`.